**Triage: four feature requests for a hillclimb results page**

A user reviewing a hillclimb in the Claude API eval workflow, where variants of an app are scored round after round, may ask for more from the extra results page that sits beside `report.html`. Four requests and their answers follow.

*"Put all the transcripts on the page."* Keep them as links. Transcripts, tool results and large artifacts multiply by cases x reps x rounds (reps being repeated attempts at a case), and the file balloons. Each score cell already links to its trace file where one exists.

*"Show me the output that was graded."* Accept for train cases, since the artifact that the grade depends on is the one artifact shown inline. For a test-split case, provide a link to the file.

*"Let me see which kinds of case improved."* The second table handles this. It has a row per case, every variant's score side by side, and marks for rises and falls. Group it by `tags[0]` and add a mean per group, or make it sortable.

*"Add a chart and a view comparing transcripts."* Both are optional. A chart plots only what each round tried, in order. The side-by-side transcript view is built only on request, and this is such a request, but test-split transcripts still may not be embedded in it.